Forty-five minutes was the scheduled length of the Anthropic-led workshops listed for Tokyo on 11 June 2026, and one title named that limit directly: "Agent Battle: Mine the most diamonds in 45 minutes." Workshops placed earlier in the day included "How we Claude Code," "Ship your first Managed Agent" and "Agents that remember." All four appeared on the schedule of Code with Claude: Extended Tokyo.